**Same URL, different outcome**

Two scripts in a ski-resort concierge project hit an identical path under the same identity. The one that exports an agent run's history succeeds. The one that pushes new input into the run is rejected with HTTP 403, and the developer suspects a typo.

The path is fine. Claude Models on Google Cloud (Anthropic managed) assigns an IAM permission to each route, and the HTTP method is part of the route:

| Route | Permission | Roles |
| --- | --- | --- |
| `GET /v1/sessions/{session_id}/events` | `sessions.get` | Admin, User, Viewer |
| `POST /v1/sessions/{session_id}/events` | `sessions.update` | Admin, User |

An identity holding `roles/claude.viewer` can read a session's events but cannot send any. The export script can stay on that role. The script that sends events needs `roles/claude.user` or `roles/claude.admin`, granted on the Google Cloud project.